# Worked example: a connector widget's button fails in Claude Desktop

An organization owner in Claude for Government has added a ticketing tool's MCP (Model Context Protocol) server as a connector. The connector shows a widget, meaning an interactive page inside Claude Desktop. One button on the widget refreshes a ticket list and another closes a ticket. Members report that refreshing works while closing fails.

The connector's **Tool policy** has these entries for the tools behind the buttons:

| Tool | Widget tool badge | Policy |
|---|---|---|
| Refresh the list | Yes | Switched on |
| Close a ticket | No | Switched on |

**Why refreshing works.** The **Widget tool** badge marks a tool made for the connector's widgets. Once switched on, such a tool is treated by Claude Desktop like one that the policy doesn't list. A widget may use a switched-on badged tool, or an unlisted tool, without asking the member.

**Why closing fails.** The close tool is listed and has no badge. Widgets can't use any listed tool other than a switched-on badged one, so the button that depends on it fails.

**The fix and its cost.** Removing the close tool's row lets the widget use it, and it also removes the owner's rule for that tool. The tool becomes unlisted, so the organization's policy no longer blocks it or makes it ask first. The widget can then close tickets without asking the member. When Claude itself uses the tool, the member's own choices determine whether Claude asks first, and a lasting approval becomes possible.

The owner has to pick one outcome: keep the row and its rule, leaving the button broken, or remove the row so that the button works with no organizational rule on the tool.